A car-rental company's developer is adding a "check again" button to an internal admin page, meant for a damage-report plugin whose automatic review never finished. She cannot find an endpoint to wire it to.

There is none. Claude Platform's Plugins API has no request for a new content scan, and reading a version through it never starts one. For an organization-owned plugin in a `manual` marketplace, the button can upload the same files as a new version, which gets its own scan. If the plugin is not pinned, members can lose it after that upload.

The other route is a retry in claude.ai, where one is offered. With neither route open, contact support. Support is also the next step if a new scan of the same files ends `errored` with the same `reason`; do not upload those files again.